# Questions and answers on the public surface of the Anthropic C# SDK

The answers reflect `CLAUDE.md` in the `anthropics/anthropic-sdk-csharp` repository.

**Which namespace holds the tool runner?**
It is in `Anthropic.Helpers.Beta`, a public sub-namespace of `Anthropic.Helpers`. The parent namespace is the curated set of helpers that users import, which is why contributors shouldn't add new internal plumbing directly to it.

**What does `Beta` mean in a name?**
The prefix follows the API's own split. Services under `client.Beta.*` and the `Anthropic.Models.Beta.*` namespaces make up the beta surface. Public helpers built over beta-only types take a `Beta*` name.

**Why aren't stable and beta types merged?**
They remain separate, with no shared base types or unified models, so that the two surfaces can evolve independently. What `CLAUDE.md` does favour is sharing the logic behind them through an internal helper instead of keeping parallel copies. `StreamedToolInput` does this for the aggregators, `MessageContentAggregator` and `BetaMessageContentAggregator`.

**How does a tool report an error to the model?**
The tool implementation throws `BetaToolError`, and the tool runner returns content marked `is_error: true` to the model. The type is a signal, not a failure, and it stands deliberately outside the `AnthropicException` family from which the SDK's own exceptions derive.

**Why do some public types begin with `Anthropic`?**
Public types placed in a namespace the SDK doesn't own, in practice `Microsoft.Extensions.AI` (MEAI), carry that prefix to avoid colliding with types the owner introduces later. `NamingConventionTest` checks this and exempts `AIContentCacheExtensions`, which is older than the convention.